`message.stop_reason` tells why a reply ended in the beta Rust SDK for the Claude API. It is an `Option`, matched against `anthropic::types::messages::StopReason`. The value `Some(StopReason::Refusal)` means the model refused, and `message.stop_details` holds the details. With `Some(StopReason::MaxTokens)`, the reply was cut off and `max_tokens` should be raised.

```rust
use anthropic::types::messages::StopReason;

match message.stop_reason {
    Some(StopReason::Refusal) => eprintln!("Refused: {:?}", message.stop_details),
    Some(StopReason::MaxTokens) => eprintln!("Cut off: raise max_tokens"),
    _ => println!("{}", message.text()),
}
```